A clinical professor weighing an AI tool for her students has one worry: that software will end up choosing which people the clinic represents. The client-intake skill in Anthropic's legal-clinic plugin (repository anthropics/claude-for-legal), run as `/legal-clinic:client-intake`, is written so that it does not decide case acceptance. It leaves whether to take the case to the student's analysis and the professor's judgment, and states: "Claude accelerates the information-gathering and structuring, not the lawyering."

What the skill does deliver is a formatted case summary. That summary carries an AI-assisted label, verification prompts and supervision routing. The student analyzes it and the professor reviews it, so the choice to accept or decline the client stays with her and her student.